**`fields` and `expand` in a Jira Cloud search body**

`fields` controls what a Jira Cloud JQL search returns, JQL being the query language for Jira issues. It can be `"*all"`, `"*navigable"` or an explicit list, and the `jira-api` skill in Anthropic's anthropics/claude-tag-plugins repository marks `"*all"` as slow. The companion key `expand` can include any of six values: `changelog`, `renderedFields`, `names`, `schema`, `transitions` and `editmeta`. On `/rest/api/3/search/jql` they are written as a comma-delimited string.